Not every review or fix in Claude Code calls for `/ship` or `/steward`, which run in your own session. If all you want is a review, run `/code-review`. If you want feedback fixed as it comes in and the work done from a cloud session, choose Auto-fix or the `/autofix-pr` command. For agents that cover entire repositories, with the bill going to an organization, the feature is Claude Ship.